Anthropic's Inference team used Claude Code in two ways described in the company's July 24, 2025 article. To test functionality in unfamiliar languages like Rust, members explained what they wanted to test and Claude wrote the logic in the codebase's native language. Members without machine learning (ML) backgrounds also had Claude explain model-specific functions. Work that normally required an hour of Google searching took 10-20 minutes, which Anthropic described as an 80% reduction in research time.